Logging lost reasoning requires a signal, because a Claude API request still succeeds when thinking blocks are dropped. Blocks can disappear after a switch, for instance from Claude Fable 5.2 to Claude Fable 5.1, or when the `"drop_block"` setting lets a request with edited earlier content continue. Send the `thinking-binding-controls-2026-08-01` beta header, and the response lists every such block in a top-level array. Read it as `InputTransformations` in C# or Go, as `inputTransformations` in Java or PHP, and as `input_transformations` in the API response.